To resume an archived multi-turn exchange with its thinking still usable, first find out which account generated it, then send the replay through that account. Sending the whole archive through some other, unlinked account is the pattern to avoid. The step is needed for conversations produced by Claude Haiku 5.5, whose thinking blocks (content blocks of type `thinking`) function in two places only: the account where the model created them and any account linked to that one.